**Q: Some of my local sessions say `office_agents/excel` and others just say `office_agents`. Doesn't the bare value always mean Microsoft Office?**

It doesn't. In the Claude Compliance API, a local session's `product_surface` field names the product it ran in, and the `office_agents` prefix covers two product families.

Claude for Microsoft 365 appears by app as `office_agents/excel`, `office_agents/powerpoint`, `office_agents/word` or `office_agents/outlook`. The Claude add-ins for Google Docs, Google Sheets and Google Slides appear as `office_agents/google_docs`, `office_agents/google_sheets` or `office_agents/google_slides`.

When the value is `office_agents` alone, the session ran in Claude for Microsoft 365 or in one of the Google add-ins, and the app was not identified. You can't assign such a session to Microsoft or Google from this field.